How many people does an organization need, in which roles, and by when? How should reporting lines, span of control and team boundaries be drawn? Which hires matter most, and in what order should they come? What will the headcount cost, and what trade-offs follow? These questions correspond to headcount, structure, sequencing and budget, the four planning dimensions set out by org-planning, a skill in the human-resources plugin of Anthropic's knowledge-work-plugins repository.